A mechanical engineer at a turbine manufacturer has started connecting an AI assistant to her team's analysis tools through the Model Context Protocol (MCP). She wonders whether anyone else in the MCP community is looking at how the protocol serves lab work and engineering design, or whether she is working it out alone.

The place for her is the MCP Scientific Computing Interest Group. It is a community group of the Model Context Protocol, and its group type is Interest Group. Its mission is to explore use cases for MCP in scientific and engineering workflows, so her turbine analysis work is the kind of case it collects from research and industry practitioners. The group is open to anyone, and she can join through the #scientific-computing-ig channel on the MCP Contributors Discord.